To stay safe on reruns, a biotech lab's provisioning script checks whether Claude is already registered in a study's Slack channel, then branches into a "create" path or a "change" path. It also logs "newly created" whenever it sees a success status.

The branch can go. In the Claude Tag API (beta, Claude Enterprise organizations only), Set Up Slack Channel accepts a channel that is already set up, meaning Claude Tag holds a settings record for it. The request returns the channel and applies any settings that you send, while the settings you omit stay unchanged. It needs Slack's own workspace and channel IDs.

The log line is wrong, though. A repeat request returns `200`, exactly as a new setup does, so the status can't distinguish the two. If the lab needs that distinction, a List Slack Channels lookup by Slack IDs beforehand shows whether the channel was set up.